**Automatic attribution from either delivery route**

An answer that points back to your documents needs no special prompting in the Claude Messages API. Whether a custom tool returned the material or you placed it directly in the user message, a supported model like `claude-sonnet-5-6` cites what it draws on. The condition is that the material arrives as `search_result` blocks with the setting below, since citations are disabled by default:

```json
{"citations": {"enabled": true}}
```

All search results in one request must use the same value. Expect few or no citations if the prompt demands JSON-only output. Managed Agents leaves citations out of its `agent.message` events.